# How to prepare and run a smart report in Claude Enterprise

A smart report is Claude's analysis of how one team uses Claude. These steps cover what has to be in place and what you choose.

1. **Turn the feature on.** Smart reports are available on Claude Enterprise plans, but they are off by default. They must be turned on in your organization's settings before anyone can use them.

2. **Have the right person set the scope.** A Primary Owner, an Owner, an Admin, or someone whose custom role includes analytics view access chooses what the report covers.

3. **Define the scope.** It has five parts:
   - the team to analyze;
   - a time range, which can reach up to the last 28 days;
   - one or more products, chosen from chat, Claude Code, Claude Cowork, and the unified chat and Cowork experience;
   - the focus areas for the analysis;
   - any custom questions you'd like Claude to answer while it analyzes the transcripts.

4. **Check the monthly allowance.** Each organization can run up to 10 reports per month at no charge. A report counts toward the 10 while it is queued or in progress, so it takes up part of the allowance before it finishes. A report that fails doesn't count.

5. **Work with the result.** You can filter the finished report by subcategory. To keep a copy, download it as HTML, which leaves the drilldowns intact so that you can still open the detail behind the charts.